`low` effort is the starting point when a workload that used to run without thinking moves to a model whose reasoning is permanent. Consider a classifier that sent `"between_tools"` to Claude Sonnet 5.5 to skip up-front reasoning on the Messages API. After an upgrade, that switch is gone, because the newer model, Claude Sonnet 5.6, always thinks and has no setting that turns thinking off.